**Switching modes during a pending check, and cheaper permission decisions**

If you change permission modes in Claude Code while a check is still pending, you get a prompt, and the outdated result is not applied. Prompt-cache costs for these checks also dropped, because the cached conversation prefix is reused from one decision to the next. Both improvements shipped on August 4, 2026, in version 2.1.221, and both concern auto mode.